Steering human attention toward the alerts that need judgement most is one way Anthropic suggests cutting incident response time. Its post "Preparing your security program for AI-accelerated offense" says each inbound alert should be investigated automatically before any person looks at it. The model doing that first pass works with read-only access to the Security Information and Event Management (SIEM) platform plus a well-scoped set of query tools. Anthropic's term for a model in this position is a "triage agent."